**A fetch that has to clear three agents' rules**

Picture a Claude Managed Agents (beta) multiagent session that runs a lead agent, with a researcher thread called by another agent. When the researcher fetches a URL, its own domain lists are only one check. The lists of the calling agent apply as well, and so do the lists that the lead agent has right now. None of these replaces another, since enforcement is simultaneous. This three-way binding of `allowed_domains` and `blocked_domains` covers agents listed in `predefined_agents` under `subagents`, separately for `web_search` and `web_fetch`.